**A 1-hour cache for the conversation, 5 minutes for subagents**

One hour for the main conversation and 5 minutes for subagents is a prompt cache split that Claude Code users can configure when they work with an API key or a cloud provider. Two settings make the separate lifetimes possible, `promptCacheTtl` and `subagentPromptCacheTtl`, both introduced in Claude Code 2.1.243.